The end-to-end evaluation in the Claude Cookbook guide "Retrieval augmented generation" (published July 2, 2024) uses an LLM judge, a model that grades another model's output. For each question, the judge compares the Generated Answer from the RAG (retrieval augmented generation) pipeline with a reference called the Correct Answer. In the recorded run, Claude 3 Haiku generated the answers and Claude 3.5 Sonnet judged them. Each verdict is XML: a `<content>` element containing an `<explanation>` and an `<is_correct>` value of `true` or `false`.

```xml
<content>
<explanation>The Generated Answer is correct. ...</explanation>
<is_correct>true</is_correct>
</content>
```